The infrastructure lead at a public aquarium is dividing on-call duties for an agent that analyzes tank water readings with scripts. She needs to know which pieces her team would operate, and which piece actually executes those scripts.

With self-hosted Claude Managed Agents, her team runs three things: the server, the server's database, and the sandboxes. The scripts are executed by workers, which are programs that take work from the server and run the agent's shell and file tools inside the sandboxes.

That split matters when she assigns network ownership. The server connects only to a defined set of destinations, such as its database and its inference provider (the service that answers its model calls). That set covers the server alone. A worker has whatever network access its container, VM, or other sandbox is allowed, so the sandbox's network rules need an owner of their own.